**`hooks modules are turned off here`**

This text can appear in the output of `claude plugin test`, the Claude Code shell command that, run from a directory holding no mod, shows whether mods can load. It means that a setting is blocking your mods. There are two possible causes: `disableAllHooks` in your own settings, or a policy set by your organization. A hooks module is the part of a mod that Claude Code loads.